A backend engineer at a small clinic-software company is building a patient search for a FHIR API. Her test query for the name Smith matches 150 records, and her first draft returns them all as one long list. She wants to know whether splitting them into smaller batches is optional.

It is not, according to the fhir-developer skill in Anthropic's Claude for Healthcare plugin (GitHub repository anthropics/healthcare). The skill's FHIR pagination reference opens with the rule: "All search results MUST support pagination. Return a Bundle with navigation links." Pagination means serving results one page at a time. The Bundle is the resource that wraps each page, and its navigation links are URLs, such as one for the current page and one for the next, that a client follows to move through the results. The plugin is experimental and provided as-is for evaluation against test or sandbox systems.